**Which issuer did we actually ask the MCP server's authorization server to trust? One failed event doesn't seem to list it.**

The field you want is `identity_assertion_issuer` on the Compliance API activity `mcp_server_managed_auth_issuer_registered`, available through `GET /v1/compliance/activities`. Its content depends on `managed_auth_mode`. In "claude" mode (Claude-issued auth) it is Claude's issuer for your organization, and in "sso" mode (IdP-managed auth) it is the issuer of your organization's identity provider. The field is always present when `outcome` is "success". For other outcomes it appears only when the request may have reached the authorization server, so an unsuccessful event for enterprise managed authorization (auto-connect) can legitimately lack it.